**Q: My script tested our telemetry destination through the beta Claude API and got HTTP 200. That means the destination accepted the span, yes?**

No, the status code doesn't tell you that. The Test a Telemetry Destination endpoint, which sends one test span to a registered OpenTelemetry destination, responds with status 200 whether or not the destination answered with a 2xx status.

```
POST /v1/organizations/telemetry_destinations/{destination_id}/test
```

The outcome is in the response's `result`. It has either the type `success`, or the type `failure` with the reason given in `error`. Your script should check the type of `result` and, when that type is `failure`, read `error` to learn why the test failed.